`allowAllClaudeAiMcps` is a Claude Code setting that only a managed source can set. It loads the claude.ai connectors that Claude Code fetches itself alongside a deployed `managed-mcp.json` file, instead of suppressing them. Placing the key in a user or project settings file has no effect, so it belongs in the settings your organization deploys to developers' machines.